**Turning a name, description and schema into a mid-conversation tool**

You have a custom tool's `name`, `description` and `input_schema`, and the Claude Messages API conversation is already underway. Put those three fields under `definition`, wrap them, and append the result to `messages` as a system message, sending the `inline-tools-2026-09-15` beta header:

```json
{
  "role": "system",
  "content": [
    {
      "type": "tool_addition",
      "tool": {
        "type": "tool_definition",
        "definition": {
          "name": "db_query",
          "description": "Run a read-only SQL query against the analytics database.",
          "input_schema": {
            "type": "object",
            "properties": { "sql": { "type": "string" } },
            "required": ["sql"]
          }
        }
      }
    }
  ]
}
```

The item in `content` is a `tool_addition` block, and the wrapper that marks it as a definition by value is `tool_definition`.